**Q: Is there anything in Anthropic's cookbook repo about getting Claude to boil several documents down into one summary?**

Yes. The GitHub repository anthropics/claude-cookbooks has a guide titled "Summarization with Claude", kept in the `capabilities/summarization` directory. Its stated aim is to explore Claude's ability to summarize and synthesize information from multiple sources, and it does so using various techniques rather than a single method. It belongs to the repository's Capabilities section, a collection of guides that showcase specific capabilities where, in Anthropic's words, Claude excels. To begin, open the main tutorial notebook, `guide.ipynb`, in that same directory.